A former nurse in her first semester of law school reads an assigned opinion twice and still cannot say what the court decided. She has her own layout for case summaries, and she wants to be tested before she sees an answer.

In the Law Student plugin from the Claude marketplace, the case-brief skill briefs a case in the student's preferred format. The plugin distinguishes two learning styles, drill-me and explain-to-me. In drill-me mode, case-brief makes the student state the holding, the court's ruling on the issue, first. That order suits her, because she has to commit to her own reading at the start. The skill is meant for use when the user says "brief [case]", "what's the holding in" or "case brief", or pastes a case, so pasting the opinion is one way for her to begin.